**Q: I'm a bench biologist and have barely touched a chatbot. I assumed the Claude Academy science course was for computational people. Would I be lost?**

That assumption is mistaken. AI Fluency for Scientists (beta) on Claude Academy is meant for working scientists in the life sciences, and it names three kinds: bench, computational and clinical. Bench scientists are as much the intended audience as computational ones. The course also requires no AI experience, so having barely used a chatbot doesn't rule you out. It begins with groundwork, such as planning how you will collaborate with an AI, and most of its 40 lessons are short hands-on exercises in Claude.